**Q: Building a model allowlist for our upload feature. Which Fable and Mythos IDs belong on it?**

The Claude Files API, which lets you upload a file once and reference it by `file_id`, supports seven models from those two families.

Fable:
- `claude-fable-5-2`
- `claude-fable-5-1`
- `claude-fable-5`

Mythos:
- `claude-mythos-5-2`
- `claude-mythos-5-1`
- `claude-mythos-5`
- `claude-mythos-preview`

An allowlist by model alone isn't the full check. A `file_id` reference in a Messages API request works on models that support the file's type. Images are supported on all current Claude models, while model support for PDFs and for other file types with the code execution tool is listed in those features' documentation.